Two teammates at an events company hit errors on the same afternoon. One sees a browser message about SharedArrayBuffer on the web version of their Zoom integration; the other finds that a freshly packaged desktop build won't start because a library file can't be located. Both problems appear in the troubleshooting table of the Zoom plugin's "SDK Logs & Troubleshooting" reference, which lives in Anthropic's knowledge-work-plugins repository.

For the SharedArrayBuffer error, the possible cause listed is missing headers, and the solution is to add COOP/COEP headers to the server. For "DLL not found", the possible cause is missing files. The table's fix is to copy all DLLs from the SDK bin folder, and it writes "ALL" in capitals, so the desktop developer copies every one of them.